**We keep a lookup table of which Claude models accept `top_k` and `top_p`. How should I update it for API version 2026-10-21?**

For requests sent with `anthropic-version: 2026-10-21`, the table has no job left. That Claude API version removed three request parameters from the Messages API: `temperature`, `top_p`, and `top_k`. The removal applied to every model, so no model name serves as an exception under this version.

A single one of the three is enough to fail the call. A request that includes only `top_k`, or only `temperature`, gets a 400 error whichever Claude model it targets. Replace the per-model lookup with one rule in your request builder: when the version header is `2026-10-21`, leave all three parameters out of the request.